`fallback_credit_token` and `fallback_has_prefill_claim` are the two fields that the Claude API's fallback credit beta adds to a refusal's `stop_details`. The first is the token that a retry on a fallback model redeems, and the second, when `true`, means the retry can continue the refused response. In a streamed response, both arrive in the final `message_delta` event.